The notice that the `/claim-chart` skill requires at the top of every output, in Anthropic's litigation-legal plugin, explains where the listed elements come from: pattern jury instructions, the Restatement, or the claim language as parsed. It then warns that the controlling authority in the user's jurisdiction may differ and always controls. The authorities it names are CACI, NYPJI, the circuit's pattern charge, the governing statute, and a Markman order.